Claude Sonnet 5.5 (`claude-sonnet-5-5`) carries two limits on refusal fallback, the mechanism by which another model serves a declined request. First, the array form of the beta server-side `Fallbacks` parameter may name `claude-sonnet-5` and nothing else; that form is documented only for the Claude API and Claude Models on Google Cloud (Anthropic managed). Second, a request that sends `between_tools` can't use `BetaRefusalFallbackHandler`, the Anthropic C# SDK's client handler for other platforms.

```csharp
Model = "claude-sonnet-5-5",
Fallbacks = new([new("claude-sonnet-5")]),
Betas = ["server-side-fallback-2026-07-01"],
```